# Decision Guide: How to Connect Claude to an Outside Service

An application that gives Claude access to GitHub, AWS, a database, or another outside service has three routes. Two of them use Model Context Protocol (MCP), in which an MCP Server wraps an outside service and exposes tools for it, and the developer's server connects to it as an MCP Client. The routes differ in who writes the tool definitions.

| Route | Who writes the tool schemas and functions |
|---|---|
| Use an existing MCP Server | The author of that MCP Server |
| Create your own MCP Server | You, inside a server that wraps the service |
| Call the service's API directly | You, on your own server |

**Does an MCP Server already exist for the service?** Check the service provider first. Providers often create official MCP implementations with tools for their own services. AWS, for example, might release an official MCP Server covering its various services. The provider is not the only possible author, since anyone can create an MCP Server implementation. An existing server offers pre-built tools that are usable immediately.

**Is there no server for the service you need?** You can build one. A developer can create an MCP Server to wrap access to any service that the application has to integrate with.

**Are you considering calling the API directly?** Count the implementation work before committing. A direct API integration leaves the tool definitions to you, whereas an MCP Server arrives with the tool schemas and functions already defined. That saved work is the practical difference between the two options.